Estimators at a construction firm use a bid-preparation tool that sends project specifications to Claude Haiku 5.5. Costs matched the forecast while jobs were small. Then a stadium project arrived with specification books running well past 100,000 tokens, and spending outran a forecast built on $0.10 input and $0.50 output per million tokens.

The word "from" in Claude Haiku 5.5's headline price marks two tiers, split by prompt length. The $0.10 / $0.50 rates cover prompts up to 100,000 tokens. For prompts over 100,000 tokens, the rates are five times higher: $0.50 for input and $2.50 for output. Prompt caching prices, both cache writes and cache reads, rise fivefold as well.

The forecast therefore needs to pick a rate by prompt length. Where one trade's chapter answers the question, sending only that chapter can keep the prompt in the cheaper tier.